`client.messages().create(params)` sends a message to the Claude API in the Anthropic Java SDK and returns a `Message`. Its argument is a `MessageCreateParams` object assembled with a builder. In the example, `maxTokens(1024L)` sets the maximum tokens, `addUserMessage("Hello, Claude")` supplies the user's text, and `model(Model.CLAUDE_OPUS_5_6)` selects the model.

```java
AnthropicClient client = AnthropicOkHttpClient.fromEnv();

MessageCreateParams params = MessageCreateParams.builder()
    .maxTokens(1024L)
    .addUserMessage("Hello, Claude")
    .model(Model.CLAUDE_OPUS_5_6)
    .build();

Message message = client.messages().create(params);
```